A logging script at a translation agency records the first thing the Claude API sends back while a reply arrives piece by piece. Kenji, who maintains it, sees an object with no text in it and suspects that his request failed.

He is looking at the opening event of a streaming response. As described in the Claude Cookbook guide "Retrieval augmented generation" of July 2, 2024, written for older Claude 3 models, a stream opened with a `message_start` event, and that event contained a Message object with empty content. Empty content at that point was normal. The reply's text came afterwards, in the delta events of each content block.

Kenji should keep reading past `message_start`, collect the content block deltas, and write his log entry once the final `message_stop` event has arrived.